Hannah curates a small museum and is developing a new exhibition in the gaps between other duties. The budget, the wall text and the floor plan each get attention on different days. She leaves herself sticky notes about where she stopped and still loses time rebuilding her train of thought.

With Claude, the AI assistant made by Anthropic, a person can come back to different pieces of a project and pick up right where they left off. Hannah can work on the wall text with Claude, turn to other duties, and return to that piece or a different one later. She can also build her new ideas with Claude into something she is proud to share, for example with her board. The Claude 101 course on Claude Academy teaches how to collaborate with Claude.